# Reference briefing: the User Usage Report endpoint in the Claude API

The Claude API reference includes an organization analytics endpoint called the User Usage Report. Anthropic documents it on platform.claude.com among the beta API pages, and its operation is titled "Get Per-User Token Usage".

A request uses the HTTP method GET and the following path:

```
GET /v1/organizations/analytics/user_usage_report
```

Anthropic describes the operation in one line: "[Legacy] Get per-user token usage across a date range." That description carries three pieces of information.

- **What is measured.** The report covers token usage. Tokens are the units of text that a language model reads and writes.
- **How it is broken down.** Usage is reported per user, and it spans a date range.
- **What its status is.** The description opens with the tag [Legacy], which is how Anthropic's documentation labels this endpoint.

The report therefore carries two status markers. It is filed in the beta part of the API reference, and its own description is tagged [Legacy].

The reference page is titled "User Usage Report" and is located at `https://platform.claude.com/docs/en/api/beta/organization/analytics/user_usage_report`.